Why would a conversation with Claude restart at the first model on every turn, even after a fallback model answered earlier? Nothing has recorded that earlier outcome. With client-side fallback (beta SDK middleware that retries a refused request on models you list), the memory of which model answered lives in one place, and the application has to supply it. That place is the state object. Pass the identical object on the first request, the second, and every later request in that conversation.